`allowedMcpServers`, Claude Code's allowlist for MCP servers, changed in version 2.1.305. It stopped filtering stdio servers from `managed-mcp.json` that use `${VAR}` only in `env`. The consequence is that a server of this kind which the allowlist left out now loads on upgrade. To keep such a server off, the changelog says to use `deniedMcpServers`.